**Q: Bubble's first AI feature was the generator that builds a whole app from a prompt, wasn't it? And did it move any numbers?**

A: It came second. Bubble, the no-code app development platform, started with a page generator. The team then built a Claude-powered AI app generator, which created full working apps from prompts. According to Bubble's Claude case study, the results of that launch were immediate. The first-week user activation rate doubled, and twice as many users were still active at the end of their first month, so first-month retention doubled as well. Both figures are tied to the launch of the app generator.